**I'm new to the TypeScript Agent SDK. Can my chat UI tell when the conversation gets compacted, and whether that happened automatically?**

It can. Watch for `SDKCompactBoundaryMessage`, which marks a conversation compaction boundary. It has `type: "system"` and `subtype: "compact_boundary"`. The details are in `compact_metadata`: `trigger` is either `"manual"` or `"auto"`, and `pre_tokens` is a number.

```typescript
type SDKCompactBoundaryMessage = {
  type: "system";
  subtype: "compact_boundary";
  uuid: UUID;
  session_id: string;
  compact_metadata: {
    trigger: "manual" | "auto";
    pre_tokens: number;
  };
};
```

Check `subtype` as well as `type`, because other messages, such as the `init` message, also use `type: "system"`. Then read `compact_metadata.trigger` to label the boundary in your UI.